Wen is an integration engineer who has been handed a payroll connector for Claude with hundreds of actions. He wants to know where to start reading, and whether any entries concern the tool catalog itself rather than pay or taxes.

The connector is the Check server, which links Claude to the Check Payroll API, and its Claude marketplace listing opens its tool list with three such names:

```
search_tools
list_toolsets
run_tool
```

These three come first, ahead of payroll-specific entries such as `approve_payroll` and `create_company`. Their names refer to tools and toolsets, the units in which the listing measures the server: over 270 tools across 18+ toolsets. The listing gives the names without parameters or descriptions, so Wen can note the exact spellings `search_tools`, `list_toolsets` and `run_tool` from it.